A rival's pitch can shift from one quarter to the next, and a sales team's counter-messaging may need to change with it. To check, the team can have Claude set today's intelligence on the competitor beside a previous quarter's battlecard (the sales reference card for that rival), report what is different in the positioning, and assess whether the counter-messaging should be updated. Used this way, Claude analyzes competitive trends over time.